**`retrieve`, `archive` and `delete` on `client.beta.sessions`**

`client.beta.sessions` in the Python SDK exposes the session operations of Claude Managed Agents, a beta feature. `retrieve` takes a session ID and returns the session, whose `.status` attribute reports its status. `archive` takes the same ID and blocks new events while preserving history. `delete` removes the session permanently. Neither `archive` nor `delete` works on a session that is `running`.

```python
retrieved = client.beta.sessions.retrieve(session.id)
print(f"Status: {retrieved.status}")

client.beta.sessions.archive(session.id)
client.beta.sessions.delete(session.id)
```